Removing a Claude project for good takes its threads, memory, and files with it and switches off its scheduled tasks, while any branches and pull requests its threads pushed to GitHub remain as they are. The action can't be reversed, unlike archiving, which **Unarchive** brings back. The permanent option is **Delete**, found in the project's sidebar menu. The Projects feature is a public beta available on Pro, Max, Ultra, Team, and Enterprise.